A policy analyst works entirely from the keyboard, with no mouse on his desk. He needs a briefing presentation for his director and wonders how far he can get that way.

In Claude Desktop for Claude for Government, Design and Slides let him ask Claude for a slide deck or a design such as a poster. With the keyboard alone, he can ask Claude to create the deck and ask Claude to change it, for example by requesting a shorter title on the second slide. Two things need more than a keyboard: editing the deck himself and exporting it both require a mouse or another pointing device. If the director wants a file, the analyst should plan to have a pointing device for the export step.

Design and Slides are in beta, need Claude Desktop 6.6395.0 or later, and are off until administrators turn them on.